**As I understand it, the Mailtrap MCP server has one tool for sending mail and a separate tool for each template operation. Have I got that right?**

Yes. The Mailtrap MCP (Model Context Protocol) server, listed as a plugin in the Claude marketplace, provides `send-email` for sending email. Template management is split across four tools, one for each operation that the plugin supports: `create-template` makes a template, `list-templates` lists them, `update-template` changes one, and `delete-template` removes one. Don't confuse `send-email` with `send-sandbox-email`, which is a different tool that belongs to Mailtrap's sandbox, its environment for testing emails.